**I've been reading about the Math Olympiad plugin in the Claude marketplace. I assume that it checks a proof by just having the solver reread its own work. Is that how it goes?**

No, that would be self-verification, and the plugin's marketplace listing presents its method as a way to catch what self-verification misses. The listing calls the method adversarial verification, meaning that the checker attacks the proof. In the listing's words, "Fresh-context verifiers attack proofs with specific failure patterns." So the checking of a competition math proof is done by verifiers that start from a fresh context, and they look for particular ways in which a proof can fail. The claim that this catches errors missed by self-verification is the listing's own.